A clinical development team may want Claude to search published studies while it works on a clinical trial protocol, beyond the trials it finds on ClinicalTrials.gov through the required Clinical Trials connector. Adding the PubMed connector gives Claude that ability. The team can take or skip this step, because PubMed is optional for protocol drafting and is not among the required additions.